**Reading `default_config.permission_policy` after a create or update**

`default_config.permission_policy` appears on each toolset in the response that you get after creating or updating an agent in Claude Managed Agents on Amazon Bedrock (beta). Its value tells you which permission policy the toolset got, meaning the rule for whether calls need approval. Java and PHP spell the path `defaultConfig.permissionPolicy`, and C# and Go spell it `DefaultConfig.PermissionPolicy`. Agents built in the Amazon Bedrock console need the same check: the console applies values of its own, so read those agents back as well.